**Q:** A code reviewer flagged my Go loop over Claude message batches as "incomplete." It calls `Next()` and `Current()` and prints IDs fine. What's missing?

**A:** Most likely the error check that belongs after the loop. The iterator from `client.Messages.Batches.ListAutoPaging` in the Claude Go SDK is used in three steps: `iter.Next()` drives the loop, `iter.Current()` gives the batch at the present position, and `iter.Err()` is consulted once the loop has finished.

```go
iter := client.Messages.Batches.ListAutoPaging(ctx, anthropic.MessageBatchListParams{Limit: anthropic.Int(20)})
for iter.Next() {
    fmt.Println(iter.Current().ID)
}
if err := iter.Err(); err != nil {
    log.Fatal(err)
}
```

Errors are caught by that final `if`, so a version without it never looks at them. Reading batch results with `ResultsStreaming` follows a matching shape, ending in a `stream.Err()` check.